A finance officer has to brief the board on the options for an old billing system and wants a short list with the trade-offs that are known.

Anthropic's article on COBOL modernization says most efforts pick from four approaches. Rehosting moves the COBOL unchanged onto cheaper infrastructure; it is fast, but the maintainability problem remains. Refactoring restructures the code without changing its behavior. Rewriting converts the code to a modern language like Java or Python. Replacing swaps the system for a commercial product, which applies only when one fits.

For the board, the distinction matters: a rehosted billing system is still the same COBOL that was hard to maintain before the move, while a rewrite leaves the company with code in a modern language.